A paralegal cite-checking a draft notices that a reference to GDPR Art. 33 carries a different label from the citations around it. He wonders whether he can skip that one.

The draft came from the reg-gap-analysis skill in the privacy-legal plugin of Anthropic's claude-for-legal repository, which sorts citations drawn from model knowledge into three tiers. The label he is looking at is `[settled]`. It marks stable, well-known statutory and regulatory references that are unlikely to have changed. The skill's examples are GDPR Art. 33, CCPA § 1798.100 and FTC Act § 5.

He cannot skip it. A `[settled]` citation should still be verified before filing, but it has lower priority. A sensible order is to work through citations tagged `[verify-pinpoint]` and `[verify]`, the other two tiers, and then confirm the `[settled]` ones before anything is filed.